**Timeline: two behaviour changes in the Anthropic Sandbox Runtime library**

**As of v0.0.76: whole commands in violation reports.** The Anthropic Sandbox Runtime (srt) files each sandbox violation under an attribution key, which is the wrapped command string unless the caller supplies a `commandId`. For an invocation wrapped without a `commandId`, the `command` shown in a violation is now the entire command rather than its first 100 characters. The same full text is what `ignoreViolations` command patterns are tested against, so an existing pattern can suppress more than it did before and never less. The 100-character cut applies to the key alone. One related case keeps that limit in reports: a key that no invocation of the current process registered is shown sanitized and cut to the key length, and the carriers of the key can be written from inside the sandbox.

**First release after 0.0.79: truthy answers stop allowing.** The ask callback, passed as the second argument to `SandboxManager.initialize`, rules on hosts that no list decided. The filter used to let a connection through on any truthy answer, including `1`, a string or an object. Those answers now deny. Only the exact value `true` allows; `false` denies with the generic reason `user denied`. An unrecognized answer gets the same generic denial, and that covers `{ allow: true, reason: '...' }`, whose reason goes unreported.

This change carries a compatibility trap. The object `{ allow: false, reason }` denies with a custom reason on a release that understands it, but an older release sees a truthy object and allows. Check `SandboxManager.askCallbackDenyReason`, which is `true` where the object is understood, and return a plain `false` where it is absent.